Code Mode in Claude Code is one of the cases where the Glob and Grep tools are reachable on macOS, Linux, and WSL, even though those platforms leave them out of the default tool set. The code that Claude writes in Code Mode can call both tools by default. If you check searches using `Bash` permission rules or hooks, add checks for `Glob` and for `Grep` as well.